Before launching a feature that describes vehicle return photos, a car rental company's platform team fills in a table of where Claude can accept images and what caveats apply. Claude vision, the ability to send `image` content blocks in a request, has stable status overall.

Four rows in the table need no footnote. The Claude API, Claude Platform on AWS, Claude Models on Google Cloud (Anthropic managed) and Microsoft Foundry are each listed as stable without platform-specific notes.

The remaining rows are stable too but carry a restriction to base64 image sources, where the encoded picture is embedded in the request. That restriction is stated only for Amazon Bedrock, including bedrock-runtime, and for Claude Models on Google Cloud (Google managed). The similar names call for care: Claude Platform on AWS is a separate entry from Amazon Bedrock, and only Bedrock carries the base64-only note.